Reaching the page as a whole, and not the entries inside it, needs an extra flag when you filter a Claude API list with the Anthropic CLI (`ant`). A GJSON path passed through `--transform` normally runs against each list item separately, so `id` there means each item's `id`. The setting that points the path at the entire page is `--format raw`:

```
ant models list --format raw --transform '<GJSON path>'
```